The recommended export prompt for moving memory from another AI service into Claude names the categories that the service should cover. They are your instructions about how to respond (tone, format, style, "always do X", "never do Y"); personal details (name, location, job, family, interests); projects, goals, and recurring topics; tools, languages, and frameworks you use; preferences and corrections you've made to its behavior; and any other stored context. You can customize the prompt to exclude sensitive information before importing into Claude.